# How to add a second MCP tunnel install with Argo CD and your own CA

These steps deploy another Claude Enterprise MCP tunnel stack through Argo CD with the **Your own CA** option. In that option you create the certificate authority (CA), and the stack's setup component reads it from the `tunnel-ca` Secret.

**1. Start a new Application.** Don't repoint the Application of a stack that is running, because that replaces the stack. Name the new Application after the install, and make its destination the namespace with that same name.

**2. Leave `tunnel-ca` unmanaged.** Create that Secret outside the Application's manifests, where a prune can't delete it. A setup token's Secret stays out as well on installs that use one, since the setup component runs before Argo CD applies the manifests.

**3. Pin the verified chart and add values.** On Argo CD 3.1 or later, put the chart digest in `targetRevision`. Chart values go under `helm.valuesObject` inside `source`:

```yaml
source:
  repoURL: oci://us-docker.pkg.dev/anthropic-public-registry/charts/tunnel
  path: .
  targetRevision: <chart-digest>
  helm:
    valuesObject:
      certificates:
        caSecret: tunnel-ca
      setup:
        skip: false
```

The example shows only some of the values. Before Argo CD 3.1, the source uses a `chart` field, which takes nothing but a version. In that case, copy the verified chart into a registry under your control that has immutable tags, and set the exact version.

**4. Check copied values, then sync.** Values borrowed from the first install may contain `setup.skip: true`. Change that to `false` for this first sync.

**5. Turn setup off again.** After the first sync, set `setup.skip: true` and sync once more. If you omit this, later setup runs on Argo CD can hand running pods a certificate that the tunnel doesn't trust. Continue when the pods are Ready.